**Side by side: buffered messages and live previews in Claude Managed Agents**

Assistant text can reach a Claude Managed Agents (beta) event stream in two forms. The buffered form is always present. The preview form is an optional addition for interfaces that need to display text during generation.

| | Buffered message | Live preview |
| --- | --- | --- |
| Event types | `agent.message` | `event_start`, then `event_delta` events |
| Timing | After the producing model request finishes | While the model is generating |
| Availability | Default | Requested with `event_deltas[]` |
| Text | The full content | One fragment per delta |

Without previews, a reader sees none of the reply until the buffered event lands. With them, the stream first announces what is coming and then sends the pieces:

```json
{"type": "event_start", "event": {"type": "agent.message", "id": "sevt_01abc..."}}
{"type": "event_delta", "event_id": "sevt_01abc...", "delta": {"type": "content_delta", "index": 0, "content": {"type": "text", "text": "Here is the summary"}}}
```

In the first line, the inner `event` object holds two fields, the `type` and the `id` of the upcoming event. In the second, `event_id` points back at that message, and `delta` holds three fields: `type` with the value `content_delta`, an `index`, and a `content` object of type `text`. The new fragment is in that object's `text` field, so the full path to it is `delta.content.text`.

A third format is easy to confuse with these. Messages API streaming uses the type `content_block_delta`, whereas Managed Agents previews use `content_delta`. The wire formats differ, so accumulator code built for the Messages API needs changes before it can process a Managed Agents preview.